Categories 4 to 6 of the launch-review skill's default framework, in the product-legal plugin of Anthropic's claude-for-legal repository, apply when a team has no framework of its own. Category 4, IP (intellectual property), covers third-party code or content, open-source license checks and outputs that could infringe; it is skipped when there are no new dependencies and no user-generated content. Category 5, third-party, covers a new vendor, partner or integration and is skipped with no new external parties. Category 6, regulatory, asks whether a regulated sector, audience or jurisdiction is touched, and is skipped when users, sectors and jurisdictions match the existing product.